**I set HTTPS_PROXY, so why can't my proxy add auth headers?**

*My Agent SDK app's traffic shows up at the proxy, so I expected to be able to edit the requests. All I see is encrypted data.*

That is the expected behavior. These two variables are the system-wide way to make Claude Code and the Agent SDK route HTTP traffic through a proxy:

```bash
export HTTP_PROXY="http://localhost:8080"
export HTTPS_PROXY="http://localhost:8080"
```

For HTTPS, though, the proxy creates an encrypted CONNECT tunnel. Without TLS interception it cannot see or modify what the requests contain, so it can't add headers. Editing that traffic takes a TLS-terminating proxy, which decrypts and re-encrypts it. For sampling requests to the Claude API only, pointing `ANTHROPIC_BASE_URL` at an HTTP proxy address gives the proxy plaintext requests.